**Reference card: browser use exceptions by model, plus where the work runs**

Claude's browser use tool is a client toolset: Claude issues calls such as `navigate` and `screenshot`, and your application carries them out in its own browser. This card covers the models whose Messages API support for the tool is uneven across three cloud platforms.

| Model | Amazon Bedrock (bedrock-runtime) | Claude Platform on AWS | Microsoft Foundry (hosted on Azure) |
| --- | --- | --- | --- |
| Claude Opus 5.6 | Listed | Listed | Not listed |
| Claude Fable 5.2, 5.1, 5 | Listed | Listed | Not listed |
| Claude Mythos 5.2, 5.1 | Listed | Not listed | Not listed |
| Claude Mythos 5 | Not listed | Not listed | Not listed |

**Opus.** A developer on Foundry (hosted on Azure) chooses among Claude Opus 5.5, Claude Opus 5, and Claude Opus 4.8.

**Fable.** All three versions behave alike in this table: they work with browser use on either AWS platform, and the Azure-hosted platform has none of them.

**Mythos.** Within these three columns, bedrock-runtime is the sole option, and only for versions 5.2 and 5.1.

**Data terms.** The tool's data handling terms apply to the endpoint `/v1/messages` with the `browser` toolset. There it is eligible for zero data retention (ZDR), with restrictions for Covered Models, and it is not covered under HIPAA readiness.

**Execution.** Because the tool is client-side, Anthropic performs none of the browser actions. Anthropic also keeps no page content beyond standard API handling. The Covered Models restrictions on ZDR still apply alongside that statement.